A monitor that rechecks Claude token counts every five seconds is polling too often for the Admin API's older reports. Space repeated checks roughly a minute apart. Within a single check, you don't have to wait between pages: keep following `next_page` for as long as `has_more` is true, at a quicker pace if you like. This guidance applies to both legacy endpoints, `usage_report/messages` and `cost_report`.